**Q: My debug log prints `[thinking] ` followed by nothing on Claude Sonnet 5. Is the Java SDK dropping the text when it parses the response?**

The SDK isn't losing anything. Thinking display, the setting that determines whether reasoning text comes back, defaults to omitted on Fable 5/5.1/5.2, Mythos 5/5.1/5.2, Claude Opus 4.7+ and Claude Sonnet 5+. On those models the thinking text is empty unless the request opts in.

Opt in on the adaptive thinking config (the mode where Claude decides when and how much to think) by adding a `.display(...)` call with `SUMMARIZED`:

```java
.thinking(ThinkingConfigAdaptive.builder()
    .display(ThinkingConfigAdaptive.Display.SUMMARIZED)
    .build())
```

`ThinkingConfigAdaptive` is in `com.anthropic.models.messages`, and the text is read with `t.thinking()` on each thinking block.